Before letting his logistics team use a new assistant for parcels, an operations manager at a pet supply company wants to know exactly which shipment actions it exposes.

The AfterShip Post-Purchase plugin for Claude names five shipment tools: `list_shipments`, `get_shipment`, `update_shipment`, `retrack_shipment`, and `mark_shipment_status`. It also provides `list_tracking_filter_options` and `get_field_options`. The manager can read these against what the plugin offers in conversation: searching shipments and looking up specific orders on one side, and correcting shipment records, retracking stalled parcels, and marking a final delivery status on the other. Those three changes happen with the user's confirmation, and the plugin's listing says they are always scoped to the user's organization and the user's own AfterShip role.